A QA tester pastes the address of her team's Zoom tool into an ordinary browser and gets an error with nothing useful on screen. She asks what visitors outside Zoom ought to see.

The Zoom Apps SDK only functions inside the Zoom client; in a regular browser, `config()` throws an error. The quick start in the zoom-apps-sdk skill, from the Zoom plugin of Anthropic's knowledge-work-plugins repository, wraps `config()` in try/catch and shows a fallback demo or preview mode. Its CDN example calls `init()` on `DOMContentLoaded` and also shows demo mode after 3 seconds if the SDK object is missing:

```javascript
let sdk = window.zoomSdk;

async function init() {
  try {
    const configResponse = await sdk.config({
      capabilities: ['shareApp', 'getMeetingContext', 'getUserContext'],
      version: '0.16'
    });
  } catch (error) {
    console.error('Not running inside Zoom:', error.message);
    showDemoMode();
  }
}

function showDemoMode() {
  document.body.innerHTML = '<h1>Preview Mode</h1><p>Open this app inside Zoom to use.</p>';
}

document.addEventListener('DOMContentLoaded', () => {
  init();
  setTimeout(() => { if (!sdk) showDemoMode(); }, 3000);
});
```